A technical lead at an outdoor-gear retailer wants two assistants: one inside the company's app to help customers shop, and one for staff who run the back office. Before designing anything, she wants a working example from Anthropic to study.

The GitHub repository anthropics/commerce-agents is the public reference for commerce agents on Claude. It contains a shopping agent, which a business embeds in its app for customers, and a merchant agent, which staff use for the back office. Each agent is defined once and runs on three paths: the Messages API, the Claude Agent SDK and Managed Agents. The repository also includes four vertical examples and a Claude Code plugin named commerce-builder.

Its `CLAUDE.md` file is written for agents working in the repo, commerce-builder plugin users included. It covers the layout, design rules, conventions and verification commands.